**When a sandbox worker's key fails on Claude Platform on AWS**

A worker that presents a Console environment key to Claude Platform on AWS cannot authenticate with it. Two alternatives are accepted: an AWS-Console API key plus `AnthropicSelfHostedEnvironmentAccess`, or IAM/SigV4. Two more limits apply on this platform. Memory stores cannot be attached to sessions on self-hosted environments, and among the work endpoints, the `GET /v1/environments/{id}/work` list call is the unsupported one. These are the conditions of the self-hosted sandboxes beta on Claude Platform on AWS.